An escape-room designer's TypeScript app recently gained a progress view that loops over stream events while Claude writes puzzle scripts into a tool. An error that used to be handled now escapes as a rejected promise.

With `eager_input_streaming: true` the Claude API sends tool input unvalidated, and the TypeScript SDK materializes it at `content_block_stop`. If the JSON is unparseable, the error rejects whatever is being awaited at that moment: the `for await` loop when events are iterated, otherwise `await stream.finalMessage()`. Adding the loop moved the failure. One guard should enclose both:

```ts
try {
  const stream = client.messages.stream(params);
  for await (const event of stream) render(event);
  message = await stream.finalMessage();
} catch (err) {
  if (!isJsonParseError(err)) throw err; // app's own test
  // capped retry
}
```

Typed API errors such as `AuthenticationError` and `RateLimitError` are rethrown so that they are not mistaken for bad JSON.